In a podcast production tool, a Claude Managed Agents (beta) agent writes show notes for a back catalogue. A producer hits stop moments after the batch ends. The session goes idle, and the app displays "all finished" although the agent never responded to the batch ending.

The batch was a dynamic workflow run, and the agent normally takes a turn on an ending notice after each run. An idle that the client's own request causes, an interrupt for example, doesn't count as proof of completion. The rule depends on recent history: if a run ended since the last idle that counted, the app waits for the next idle. If none ended, it treats the idle like any other.

Interrupts add a stricter condition for that wait. After one, the app counts only an idle that comes after its next `user.message` or `user.define_outcome` event, so it should remember that it interrupted.